A registered Claude Code plugin marketplace whose name imitates an official marketplace no longer loads. To see which one is affected, run `claude plugin list` or open `/plugin`; from v2.1.282 on, both show `Claude Code refuses the marketplace name "<name>"` and advise removing it. Before you do, note that the marketplace's plugins get uninstalled too, and their data, options, and secrets are deleted where possible.